**I'm building an admin screen that shows everything attached to a Claude Managed Agents session. What does the Java SDK return, and is every item the same type?**

The beta call `client.beta().sessions().resources().list(session.id())` returns the session's resources, with the entries in `.data()`. They don't share one type: each entry is a discriminated union, a value that holds one of several variants. Test for the variant first, then convert. `isFile()` pairs with `asFile()`, and `isGitHubRepository()` pairs with `asGitHubRepository()`. Both variants expose `id()` and `_type()`.

```java
var listed = client.beta().sessions().resources().list(session.id());
for (var entry : listed.data()) {
    if (entry.isFile()) {
        var fileResource = entry.asFile();
        System.out.println(fileResource.id() + " " + fileResource._type());
    } else if (entry.isGitHubRepository()) {
        var repoResource = entry.asGitHubRepository();
        System.out.println(repoResource.id() + " " + repoResource._type());
    }
}
```